`session.append`, `skill.prompt`, and `ui.render{component=AskUserQuestion}` are hooks through which a Claude Code mod (a plugin running code inside Claude Code) changes what Claude reads or what the user sees. `session.append` can rewrite each conversation row before it's stored, such as a tool result's text, except rows that the built-in guard policy mod passes over and rows holding a skill from an MCP server. `skill.prompt` can change a skill's text before Claude reads it, including a skill from an MCP server. `ui.render{component=AskUserQuestion}` can redraw the dialog Claude uses to ask the user a question.